Since a meal kit company added gift subscriptions and allergy swaps, its Claude support chatbot has fumbled some of the new questions. An engineer proposes a month of rebuilding the application with several new components.

A chatbot's architecture can evolve as its complexity grows, but two less exhaustive options are worth considering before further layers are added. The first is prompt engineering: making the most of the existing prompts and optimizing them, with the prompt engineering guides as help for writing effective ones. The second is adding tools to the prompt, which can include prompt chains, and checking whether they achieve the required functionality. Tool use gives Claude access to the company's APIs so that it can act on behalf of customers. The meal kit team tries both before deciding on the rebuild.